A user-facing application with real-time interactions needs fast responses most of the time and deeper thought only occasionally. The Claude family that fits this pattern is Claude Haiku. For the rarer hard task, a developer using Claude Haiku 4.5 can enable extended thinking with a token budget so that the model thinks the problem through; the developer has to set this up, since Haiku does not pick its own amount of reasoning.